A delivery-scheduling assistant for couriers checks conditions at the destination through a function that the developer defined. Its size check looks at the courier's question alone and leaves the function's definition out.

Token counting on the Claude API supports client tools, so the definition can be part of the measurement. In the Python SDK, `tools` goes to `client.messages.count_tokens` alongside `model` and `messages`, and each tool has a `name`, a `description` and an `input_schema`.

```python
client = anthropic.Anthropic()

response = client.messages.count_tokens(
    model="claude-opus-5-6",
    tools=[
        {
            "name": "get_weather",
            "description": "Get the current weather in a given location",
            "input_schema": {
                "type": "object",
                "properties": {
                    "location": {
                        "type": "string",
                        "description": "The city and state, e.g. San Francisco, CA",
                    }
                },
                "required": ["location"],
            },
        }
    ],
    messages=[{"role": "user", "content": "What's the weather like in San Francisco?"}],
)
print(response.json())
```

On `claude-opus-5-6`, this request counts 403 input tokens. Server tools are treated differently: apart from the advisor tool, they return an error when counted.